# How to let a two-team developer choose which team pays in Claude apps gateway on AWS

Claude apps gateway is a private HTTPS endpoint through which developers' Claude Code sessions reach models on Amazon Bedrock. A deployment can split Bedrock spend by team by mapping one gateway model id per team to a tagged Bedrock application inference profile. When one developer works for two teams, an administrator can let them choose the billed team per session by creating an identity provider (IdP) group and a policy just for that pair.

**1. Create the pair group.** In the IdP, add the developer to a new group, for example `team-platform-and-data`. A developer who is already signed in needs to run `/login` again, or wait for the next silent refresh, before the gateway picks up the membership.

**2. Put the pair's policy at the top.** In `gateway.yaml`, the gateway by default uses the first entry in `managed.policies` that matches. The pair's policy therefore goes above both single-team policies, and its `availableModels` names both teams' ids:

```yaml
managed:
  policies:
    - match: {groups: [team-platform-and-data]}
      cli: {availableModels: [platform-claude-opus-4-8, data-claude-opus-4-8], enforceAvailableModels: true}
    - match: {groups: [team-platform]}
      cli: {availableModels: [platform-claude-opus-4-8], enforceAvailableModels: true}
    - match: {groups: [team-data]}
      cli: {availableModels: [data-claude-opus-4-8], enforceAvailableModels: true}
    - match: {}
      cli: {availableModels: [claude-opus-4-8, claude-sonnet-4-6], enforceAvailableModels: true}
```

If the two team policies set anything else, copy those settings into the pair's policy as well.

**3. Start sessions on a team's id.** The developer passes the id of whichever team the work belongs to:

```bash
claude --model data-claude-opus-4-8
```

That session bills the data team's profile. Starting with `--model platform-claude-opus-4-8` bills the platform team's.